Tile addressing in the Access Transparency transparency log (beta) follows C2SP tlog-tiles exactly. For `GET /v1/compliance/transparency_log/tile/{level}/{index}` in the Compliance API, that covers the `{level}` and `{index}` path grammar, the `x001/234` index form for large trees, and the `.p/{width}` suffix for a partial tile, meaning one that has not yet filled. A malformed `level`, `index`, or partial-tile width returns `400`. A tile position beyond the current tree size returns `404`.